Why would a session that makes two cache-breaking edits cost less than one that makes none? In Anthropic's August 2026 triage-agent runs on Claude Sonnet 5 with the 5-minute cache, the edited sessions spent their early requests at low effort, and two of the unedited sessions compacted (summarized their context) a second time. Those factors explain $0.75 USD versus $0.81 USD. Spending on rewriting the prompt cache differed by under $0.01 USD between the two, because the effort switch and the added tool were placed on the first request after the first compaction.